**As a regular member, can I check what Claude is connected to in our Slack channel, and add to it?**

You can check all of it and add one kind of thing. Open the channel's Claude Tag Configure page through the **Configure** link under any Claude reply in the channel, then select the **Tools and access** tab. It lists the channel's resolved connections along with any allowed domains. Members can read those two lists, but they can't modify them from that tab.

Plugins are different. The **Plugins** card on the same tab shows the plugins the channel has, and members may add plugins there, unless an admin has restricted editing to admins.